Three requirements apply when a new setup, skill or demo is added as an entry to Anthropic's playground repository for Claude Code. It needs a folder of its own, placed under whichever directory matches it in the directory map of `README.md`. Its starting point has to be `_template/README.md`. Every item listed in `_template/PREFLIGHT.md` has to be met, not just some of them. These requirements are written in the `CLAUDE.md` file of anthropics/claude-code-playground on GitHub.